A theater's box office staff retype each show's schedule into a desktop ticketing program and then into several event-listing websites. A developer hopes Claude, running through Amazon Bedrock's `bedrock-runtime` endpoint, can operate both, and wonders whether two different models are needed.

One model can do it. The computer use toolset and the browser use toolset are available through the InvokeModel API on select Claude models, and both work on exactly the same models, so a single availability check covers the pair.

Each is switched on by an entry in the request's `tools` array. For the desktop program, the entry's type is `computer_toolset_20260801`:

```json
"tools": [{"type": "computer_toolset_20260801"}]
```

For the websites, the request uses an entry of type `browser_toolset_20260801` instead. Confirm that the chosen model is listed for Amazon Bedrock (`bedrock-runtime`) first, since support is limited to select models.